**memory_distill work_request.md in claude-cookbooks: all transcripts at once, or batched?**

Batched. The prompt, a Claude Managed Agents example in Anthropic's claude-cookbooks repository that distills transcript files into a memory directory, tells the agent to take the transcripts in groups of about 20. Each group has to be finished before the next one begins:

```
Work through the transcripts in groups of about 20, finishing each group before you start the next.
```

The grouping happens inside a single run. The prompt also says, "Run this as one workflow run and tell me what happened," so the agent carries out the whole distillation as one workflow run and reports back on it.